**Q: I'm new here and building a screenshot-reading coding helper. Someone suggested Claude Sonnet 5. Is it up to that, and can I reuse their Sonnet 4.6 size estimates?**

Claude Sonnet 5 suits the task: it offers near-Opus quality on coding and agentic work, plus high-resolution vision (2576px). It has a 1M context window and 128K max output.

Don't reuse the estimates unchanged. Claude Sonnet 5 has a new tokenizer, the component that splits text into tokens, and it produces about 30% more tokens than Claude Sonnet 4.6 for the same text. Recount your prompts. Also be aware that Claude Sonnet 5 is an earlier Sonnet; Claude Sonnet 5.6 is the current one.